**Telling people which format an argument takes**

Someone about to run a saved message from an MCP server needs to know how to enter its values. A date could be typed many ways, and a form with a space, such as `next Monday` without quotes, loses a word in Claude Code. A sentence like "Give the day as a date like 2027-03-01." settles the question. In the MCP Python SDK, guidance of this kind for every argument belongs in the prompt function's docstring.